An engineering firm's assistant has Claude write code that calls `run_simulation`, and some simulations last ten minutes. The developer's handler blocks until each one finishes.

That is longer than the code waits. With programmatic tool calling on the Claude API, Claude's code makes the tool call, shown by a `caller` field that names code execution, and waits about 4 minutes for the result. Such a call can't be async, so a result with `status: "running"` isn't an option.

For longer work, the application sends a final result within that time, and its text says that the work continues:

```json
{
  "role": "user",
  "content": [
    { "type": "tool_result", "tool_use_id": "toolu_01", "content": "Simulation 7 is still in progress. Call get_simulation_output for the outcome." }
  ]
}
```

Claude then gets the output from a later tool call, here the firm's own `get_simulation_output` tool.